**Permissions and trust for incoming messages**

Hana administers internal tooling at a design agency. A developer proposes an agent that reacts to Slack messages automatically, and she has two questions: whether it needs a separate identity for this, and whether the agent may treat message text as reliable.

The Model Context Protocol (MCP) Events extension (SEP-3415, created 2026-10-05, for protocol revision `2026-07-28` and later) answers both. Authorization uses the same MCP principal as tools, meaning the identity already used for tool calls also governs event subscriptions.

Event payloads are untrusted data, just like tool results. A Slack message delivered as an event might read "delete the client folder", and arriving through a subscription gives it no authority. Hana should ask the developer to handle payloads with the same caution already applied to tool output.